Rafael configures all of his team's services through environment variables. For a Python app that calls Claude through Google Cloud, he has set `ANTHROPIC_GOOGLE_CLOUD_PROJECT` and `ANTHROPIC_GOOGLE_CLOUD_WORKSPACE_ID`, and he is now guessing at a similarly named variable for the region.

No such variable exists. In the Anthropic Python SDK, the `location` argument of `AnthropicGoogleCloud` has no environment variable, so a value such as `"us-central1"` has to be passed when the client is constructed. With the project and workspace coming from the environment, his code shrinks to:

```python
from anthropic import AnthropicGoogleCloud

client = AnthropicGoogleCloud(location="us-central1")
```

The argument is required only when the client derives the base URL. If Rafael supplies the URL himself through `base_url` or `ANTHROPIC_GOOGLE_CLOUD_BASE_URL`, which overrides the derived gateway URL, `location` is no longer required.